**How server-side compaction is driven**

Server-side compaction in the Claude API (beta, header `compact-2026-09-04`) follows a loop that the developer runs. After each response, the developer checks the size of the conversation. When the conversation gets close to Claude's context window, the developer asks Claude for a summary. Once that summary arrives, the developer puts it in place of the old messages, and the agent carries on with a shorter conversation. Checking, asking and swapping are all steps in the developer's own code.